**Did the Bash sandboxing policy reach this computer?**

After deploying managed settings that require Bash sandboxing in Claude Code, an administrator needs evidence that Claude Code read them before testing how sandboxed shell commands behave. The sign to look for is the entry `Enterprise managed settings` on the line labeled `Setting sources`. To see that line, start Claude Code on the test computer and enter this command at its prompt:

```
/status
```